A temperature of 0 does not make Claude's output reproducible. Temperature is the parameter that controls the randomness of a language model's predictions during text generation, and lower values give more conservative, more deterministic text. Even at 0, however, the results are not fully deterministic. Two API calls that carry identical inputs might return different outputs. This holds on Anthropic's first-party inference service and on third-party cloud providers alike.